**Timeline of an AI pilot**

Most successful AI pilots last 8-12 weeks, according to Anthropic's Enterprise AI Transformation Guide. That span is long enough for meaningful patterns to show and short enough to keep momentum. The guide sets out what to expect along the way.

**Before launch.** Concrete success metrics should already be in place, and stakeholders should understand and accept them. They typically cover four dimensions, namely adoption, efficiency, quality and satisfaction.

**The first 2-3 weeks.** Users are learning the tool, so this period goes to onboarding and adjustment.

**By week 4-6.** Measurable efficiency gains typically emerge. Efficiency measures document time saved and productivity improvements. The guide illustrates them with two examples: contract review time falling from 2 hours to 30 minutes, and customer service agents handling 13.8% more inquiries per hour.

**By week 8-10.** Quality improvements and adoption patterns become clear. Quality metrics check that AI outputs meet the organization's standards, and the guide's sample measures are 95% accuracy in data extraction, error rates below 5%, and first-pass approval rates for AI-generated content.

**Week 12.** This is the outer edge of the usual range and the point for a decision. The guide tells organizations to resist the urge to extend pilots indefinitely. When results have not appeared by week 12, the thing that likely needs adjusting is the approach or the use case, not the timeline.

Read in order, the stages show that efficiency gains usually become measurable several weeks before quality improvements and adoption patterns are clear.